**Questions and answers: why Claude Code didn't use my skill**

*What should I look at first?*
Start with the skill's `description` in `SKILL.md` and see whether it contains the keywords a user would naturally say. Then ask `What skills are available?` to confirm the skill shows up, and retry with a request worded more like the description.

*My description looks right. Why can't Claude match it?*
The frontmatter YAML may be malformed. In that case Claude Code loads the skill's body with empty metadata, which leaves `/skill-name` working but gives Claude no description to match. The parse error appears when you run with `--debug`.

*My skill sets `paths`. What are the patterns relative to?*
They should be relative to your primary working directory, and the files Claude reads, edits, or writes should be inside it.

*Does a different directory ever apply?*
Claude's current directory is the one to check in three situations: you're outside a Git repository; a subagent from the Agent tool or from a workflow handles the files; or Claude ran `cd` into a nested repository, a nested worktree, or a directory you added outside your primary one.

*The files are in a sibling git worktree. What now?*
Launch Claude Code in that worktree, or move the session there with `/cd`. If you brought the worktree in with `/add-dir`, ask Claude to `cd` there as well.